An agent pinned to `"global"` inference works until its workspace stops allowing that geo. From then on, Claude Managed Agents (beta) blocks new sessions from the agent, and sessions already running refuse additional turns, though the `inference_geo` pin was accepted originally. Validation is repeated on purpose, at pin time, at session creation and at every turn, because compliance and data residency in a workspace depend on it. The list consulted each time is the workspace's `allowed_inference_geos`.